**Choosing a channel in the Zoom Contact Center iOS SDK**

Four channel types are available when an iOS app starts a Zoom Contact Center service: `.chat`, `.video`, `.ZVA` and `.scheduledCallback`. One of them is picked right at the start of service initialization, before the app gets a service instance or sets a delegate. As described in the contact-center skill of the Zoom plugin for Claude, found in `anthropics/knowledge-work-plugins`, only one step comes ahead of that choice, and it is building the item named `ZoomCCItem`.

```
1. Build ZoomCCItem
2. Select channel type: .chat, .video, .ZVA or .scheduledCallback
```